A build engineer reviewing a colleague's automation sees that Claude generates JavaScript and that this code is executed automatically. She asks whether the generated code can delete files or run shell commands on the build machine.

For a Claude Code dynamic workflow, it cannot. The orchestration script that Claude passes to the Workflow tool has no access to the filesystem or the shell. It spawns subagents, holds their results in variables and applies connecting logic such as filtering and loops. Only the agents it spawns can touch files or the shell.

Her review should therefore focus on the agents' permissions. They run in `acceptEdits` mode and inherit the `allowed_tools` list set in `ClaudeAgentOptions` in the Python Agent SDK. Non-interactive runs also auto-allow read-only commands outside that list and deny the rest. Dynamic workflows require Claude Code v2.1.154 or later; SDK 0.2.90 and later bundle a compatible CLI.